**Q: For SSH Code sessions in Claude Desktop on Claude Models on Google Cloud (Anthropic managed), can my helper script just print my own gcloud token, like this?**

```bash
#!/bin/bash
exec gcloud auth application-default print-access-token
```

Don't use that script for SSH sessions. A file or token from a user's gcloud sign-in carries that user's other Google Cloud permissions too. For the helper script's token, and for any credentials file on the host, use an identity whose only role is `roles/claude.user`, such as a dedicated service account.

Even that identity can read and change resources in every Claude workspace in the Google Cloud project. Claude Desktop also uses the helper script's identity for sessions on the device, so your choice affects local sessions as well as remote ones.